**Q: Somebody changed our organization's default design system in Claude. Where is that logged, and did it edit the design system itself?**

The Compliance API feed, `GET /v1/compliance/activities`, logs it as `claude_artifact_type_default_updated` (object `ClaudeArtifactTypeDefaultUpdated`). The activity records that an organization's default artifact for an artifact type, such as its default design system, was set or cleared. Check `action` for `"set"`, `"cleared"` or `"unspecified"`. The `scope` field says whose default changed and is either `"org"` or `"unspecified"`.

No content was edited by this event. The activity names two artifacts, the default one and the published one that defines the template, and neither of them is itself modified.